Compare a first delivery of a Claude Managed Agents (beta) webhook with its retry, and the headers show both a constant and a change. The constant identifies the event: it matches the payload's top-level `event.id` on all attempts, and it is sent as `webhook-id`. The change is the signing time of the attempt, regenerated for each retry and sent as `webhook-timestamp`. A third header accompanies them on every request, and its name is `webhook-signature`.